`phone:read:recording_transcript` is the granular OAuth scope for the Zoom Phone endpoint "Download a phone recording transcript". The Zoom plugin's `granular-scopes.md` reference in anthropics/knowledge-work-plugins lists it unsuffixed and also as `phone:read:recording_transcript:admin` and `phone:read:recording_transcript:master`. It is distinct from `phone:read:call_recording`, which is the scope given for "Download a phone recording", the endpoint that downloads the recording itself.